Marcus maintains a reporting script for a logistics company. After each Claude API call he copies the SQL out of the reply by hand and pastes it into his database client. He wants the script to do that step itself.

The Claude Cookbook guide "Text to SQL with Claude" (September 23, 2024) ends its prompt with "Provide only the SQL query in your response, enclosed within <sql> tags." The tags give the Python code fixed markers to split on:

```python
def generate_sql(prompt):
    response = client.messages.create(
        model="claude-sonnet-5-5",
        max_tokens=1000,
        messages=[{"role": "user", "content": prompt}],
    )
    return "".join(block.text for block in response.content if block.type == "text").strip()

def run_sql(sql):
    conn = sqlite3.connect(DATABASE_PATH)
    result = pd.read_sql_query(sql, conn)
    conn.close()
    return result

result = generate_sql(prompt)
sql = result.split("<sql>")[1].split("</sql>")[0].strip()
result = run_sql(sql)
```

`client` is an `Anthropic()` client from the Python SDK, and `DATABASE_PATH` points to a SQLite file. Text blocks are selected by type because current models may return a leading thinking block.